Results of the three-arm protocol are broken out per traffic class. For each class, a team migrating a Claude API integration to preserved thinking sets these figures next to one another: the eval scores of Arm 1 (existing baseline), Arm 2 (unfixed harness) and Arm 3 (fixed harness), the token usage, and two drop counts. The drop counts tally lost `thinking` blocks and come from Arm 2 and Arm 3, the two runs with `drop_block` set, since Arm 1 involves no new run.